Wix reported that its engineers had a working commerce agent taking prompts within fifteen minutes during a pilot. The company's statement appears in Anthropic's article "Building commerce agents with Claude." Wix said the pilot showed the potential of combining Anthropic's AI capabilities with Wix's commerce platform and its deep expertise in commerce for SMB (small and medium-sized businesses).